Product announcements can be produced from several kinds of input: a PRD (product requirements document) or tech spec, which an embedded AI writing assistant converts into a marketing-grade announcement in seconds; any Jira epic or set of issues, through a direct integration that creates announcements automatically; and a Loom video, through transcription and announcement synthesis. Anthropic's case study lists these as the three Claude-powered features of the core LaunchNotes product.